A ferry-booking agent on Claude Fable 5.1 is waiting for a seat-availability lookup when a storm warning arrives. The backend tries to add "afternoon crossings are suspended" as standing context and the request is rejected, though similar updates worked earlier.

Timing is the cause. The Claude Managed Agents session is idle with `stop_reason: requires_action`, meaning that it is blocked on a `user.custom_tool_result` or `user.tool_confirmation`. In that state, a `system.message` (the event that appends system-level context) is accepted only when it trails a tool result event in the same request. Sent alone or alongside a `user.message`, it is rejected until the pending tool events are resolved.

The fix is one request to `POST /v1/sessions/{id}/events` with the lookup's `user.custom_tool_result` first and the `system.message` after it. Async tools add an exception: with them, the event can also follow a `user.message` in the same request.